**Decision guide: which statements in a Clinical Trial Forecast report become claims**

The Clinical Trial Forecast skill in Anthropic's anthropics/life-sciences repository checks the headline claims of its probability-of-technical-success forecast. Its claim-extraction prompt sets the test for Claude: would a skeptical reader want this statement checked? The questions below apply the prompt's categories to a single statement.

*Is it a bottom-line, summary or thesis bullet?* Every such bullet is extracted.

*Is it an issue heading?* It qualifies when the heading asserts a fact.

*Is it a quantitative fact?* It qualifies when it carries a recommendation or an estimate. The prompt names trial design facts, prior-phase results, placebo rates and attrition, precedent effect sizes, attenuation factors, failure-mode rates, regulatory rules and timelines, and costs.

*Is it a stated simulation parameter value?* If the report has a model, each such value is extracted together with its justification.

*Is it a recommendation?* All recommendations are extracted.

*Is there anything public to check?* A claim that is purely the forecast's own judgement, with nothing public to check, gets the flag `sponsor_only` set to true. The same flag applies when the claim's substance rests only on the person's request or on the background that person supplied.

*How long can the list be?* The output stops at MAX_CLAIMS, a number supplied in the brief for the claims step. The order runs from the most decision-relevant claim downward.